The TRES Finance Organization Wallets report (`INTERNAL_ACCOUNTS`) has four listed uses in the catalog of the tres-report-advisor skill, part of the TRES Finance plugin for Claude Code: audit preparation, where it is evidence of monitored addresses; wallet registry review; compliance documentation; and onboarding verification. The catalog gives Asset Balances as its related report, since that export shows balances per wallet.